**Code review: chunks from the Anthropic Streaming API render fine in our Claude support widget. Anything missing?**

Check whether the complete reply gets saved anywhere. Implementing streaming for a Claude support chatbot has four steps: use the Streaming API, prepare the front end for incoming text chunks, display each chunk on arrival, and add a mechanism to save the full response. Your description covers the first three.

The fourth step exists for users who navigate away and come back. With the full response saved, a customer who leaves the chat to look up a policy detail can still view Claude's answer on returning.